A conversation started next to a webpage in Chrome can be picked up later on another device, since it is stored in the person's history. That behavior comes from the Claude in Chrome side panel running as a Claude Cowork session, which also explains why the panel may look different than before: it matches Cowork on web and desktop. Pro, Max, Ultra, and Team plans have this; Enterprise plans have it once an admin enables it.